An orchestra's administrator is building a small console for tidying up plugins that staff created for themselves. The mock-up has four buttons: upload a fix, roll back, set a default, and delete. Which ones can work?

Only delete. The Plugins API for Claude Enterprise organizations allows deleting a member's plugin:

```http
DELETE /v1/organizations/plugins/{plugin_id}
```

Uploading to, changing the served version of, or setting the default for a member's plugin or personal marketplace returns `403`. The other three buttons should be hidden for member-owned items.

The console also needs to separate the authentication failures. A `403` can mean that the Enterprise Admin API key lacks the required scope: `GET` endpoints accept `read:plugins`, and `POST` and `DELETE` endpoints accept `write:plugins`. A `401` means that the `x-api-key` header is missing or the key is not recognized.